**Q: I set `CLAUDE_CODE_MAX_CONTEXT_TOKENS=400000`, but Claude Code still acts as if our gateway model `my-gateway-opus[1m]` has a million tokens. Why is it ignoring me?**

The `[1m]` in the ID is the cause. When Claude Code doesn't recognize an ID and it contains `[1m]` in any casing, Claude Code assumes a 1M window, and a value under 1M in the variable doesn't apply on its own. Set a second variable before launching:

```bash
export CLAUDE_CODE_DISABLE_1M_CONTEXT=1
export CLAUDE_CODE_MAX_CONTEXT_TOKENS=400000
```

Claude Code then sizes the ID like the same ID without `[1m]`, so your declared window applies and proactive compaction is kept. Because 400K is above 200K, you can expect a warning that the 200K limit isn't enforced. That warning is normal for any declared window above 200K in this configuration.